**I'm adding web search to my Claude app on Vertex AI and I'm a bit nervous. What stops Claude from searching over and over and racking up calls?**

The `max_uses` field in the web search tool's schema does that. It limits how many searches Claude can perform. A limit matters because Claude might not stop after one search: it can read the initial results and then run follow-up searches based on them. Setting `max_uses` prevents that from turning into excessive API calls. This Python schema, from the Claude Academy course "Claude with Google Cloud's Vertex AI", allows up to five searches:

```python
web_search_schema = {
    "type": "web_search_20250305",
    "name": "web_search",
    "max_uses": 5
}
```

The course treats `max_uses` as a required field, alongside `type` and `name`.